Back from a week of leave, a hospital pharmacist named Owen has lost track of his commitments and wants a quick picture before his first meeting.

With the productivity plugin from anthropics/knowledge-work-plugins installed, he can ask "what's on my plate" or "my tasks". The plugin's task-management skill gives Claude three steps for either phrase. Claude reads `TASKS.md`, the shared task file in the current working directory. It summarizes two of the file's four sections, Active and Waiting On. It also highlights anything overdue or urgent.

The steps name only those two sections for the summary, not Someday or Done. If a task in Owen's Active section carries a "due [date]" note whose date passed while he was away, the skill asks Claude to call attention to it as overdue.